A trip-planning assistant marks the end of the traveler's first message for caching and sends every later message with no mark. The developer sees that later requests sometimes read from the cache and concludes that each new turn must be getting saved.

That conclusion doesn't follow on message threads, the beta Claude Messages API feature (header `message-threads-2026-08-12`) that stores a conversation briefly so each request carries only new messages. A `cache_control` breakpoint on the final block of a request's `messages` writes the cache on that particular request. A request that has no breakpoint might still read part of the conversation from the cache, which would explain what she saw.

To get each new turn cached, she needs a breakpoint on every request. She can put one on the last message block each time, or send the same top-level `cache_control`, such as `{"type": "ephemeral"}`, from the create request onward.